An agent loop on the Claude API that alters how tools are selected from one step to the next pays for a fresh cache entry, because a different `tool_choice` invalidates the prompt cache. The presence or absence of images, at any position in the prompt, has the same effect. When comparing two requests to explain a miss, line up four things: the thinking configuration, `output_config.effort`, image usage and `tool_choice`. Checking that they match is a standard prompt caching troubleshooting step.